**I run sales for a roofing company and we're on Trussi. If I hook up the Trussi AI plugin, can I just ask Claude to pull up a job, or will it only give me a name and a status?**

You get more than a name and a status. The Trussi AI plugin, listed in the Claude marketplace, lets you ask Claude to find and open projects and customers in your Trussi roofing CRM with full job detail. That detail covers the status, the quotes, the files and the measurements. For a sales lead, the plugin also lets you check the sales pipeline, the dashboard and the leaderboard by asking in ordinary words.